Marta leads a small web team and started half a dozen coding tasks with Claude Code in the cloud this week, some from her phone and some from her terminal. She has been pasting links into a notes file to remember which ones are done, and the file is already out of date.

She can drop the notes file. Claude Code cloud sessions, the sessions that run on cloud infrastructure, are listed in the sidebar at claude.ai/code. From that sidebar she can review a session's changes, share a session with teammates, archive work that's finished, or delete a session she no longer needs. One exception applies to sharing: a session that has been connected to her own computer can't be shared, even after she disconnects it.